**How to take Claude ticket routing from first prompt to integration**

Ticket routing means classifying a customer support ticket, for example by intent, and sending it to the right place. These steps describe a path for doing it with the Claude API.

1. **Begin in the Claude Console.** Open https://platform.claude.com/dashboard, where you can start building your routing workflow and evaluating it.

2. **Consult the classification recipe.** Anthropic's recipe at https://platform.claude.com/cookbook/capabilities-classification-guide contains additional example code and detailed guidance on evals, the tests that measure how well a classifier performs.

3. **Review your ticketing system's APIs.** What they offer decides how the router can be connected. Note whether the system can send webhook events and whether your code can fetch the latest tickets from it.

4. **Pick push or pull.** In a push-based setup, the ticket system sends a webhook event that triggers your code. In a pull-based setup, your code retrieves the latest tickets on a given schedule and routes them when it pulls them.

5. **Wrap the script in a service.** This step is needed whichever option you picked in step 4.

As an example, suppose step 3 shows that your system lets outside code retrieve tickets but has no way to send webhooks. Pull-based integration is then the fit, and the service from step 5 fetches and routes tickets on its schedule.